"Agents that remember", the Code with Claude 2026 workshop on agent memory, asks participants to keep the Console at https://platform.claude.com/ open next to a terminal, since both are used throughout. Its exercises give instructions in two forms, one through the preview `ant` CLI and one through the Console. In the Console, the agent created by the bootstrap script appears as `cwc-agent` and the environment as `cwc-env`.